Formality, energy and technical depth can shift from one piece of content to the next depending on context, while a brand's "We Are / We Are Not" statements stay fixed. The adjustable qualities are called tone, and the fixed statements are called voice constants. Claude is instructed to apply the constants and flex the tone by `/brand-voice:enforce-voice`, a command in the Brand Voice plugin from Tribe AI for Claude Cowork.